The `--limit` flag is easy to misread on list commands of the Anthropic CLI (`ant`). It sets the server page size and nothing else. Because `ant` paginates Claude API list endpoints automatically, a small `--limit` does not bound the number of results returned; the CLI keeps following pages. The flag that puts a ceiling on the total is `--max-items N`.